**Q: Token Weather: what does it depend on, and who supports it?**

The Token Weather mod for Claude Code has no dependencies. Its README lists "None" in the dependencies table and "None." under third-party notices. The mod is one hooks module that reads context usage figures and draws one line of UI. To run, it needs a terminal and Claude Code 2.1.287 or later, where mods load by default.

No support is promised. Token Weather is shared as-is as part of claude-code-playground, the anthropics/claude-code-playground repository on GitHub. The README states: "Not an official Anthropic product; no support or maintenance is implied." It points readers to the repository's root README and LICENSE.